A QA engineer approved three new Claude Code rules and now needs to know what was actually written and whether it landed in the right place. The `/hookify` command of the hookify plugin (anthropics/claude-plugins-official) builds that check into its last step. After writing the rule files, Claude is told to show the user which files were created and what each rule triggers on, as in the command's sample:

```
Created 3 hookify rules:
- .claude/hookify.dangerous-rm.local.md
- .claude/hookify.console-log.local.md
- .claude/hookify.sensitive-files.local.md

These rules will trigger on:
- dangerous-rm: Bash commands matching "rm -rf"
- console-log: Edits adding console.log statements
- sensitive-files: Edits to .env or credentials files
```

The command also tells Claude to list the files afterward, to verify that they were created in the correct location.